Sketching the architecture for a food-delivery refund assistant, a tech lead sorts the moving parts into two piles. Some change perhaps monthly, such as the prompt, the tool list and the container setup. Others appear thousands of times a day, one for every customer complaint. She wants to know which tooling handles which pile.

Claude Managed Agents recommends the split "CLI for the control plane, SDK for the data plane." Agents (stored model, prompt and tool configuration) and environments (container templates) are relatively static resources. They are managed with the `ant` CLI as version-controlled files synced with `ant apply`, by hand or from CI.

Sessions, the stateful interactions with an agent, are dynamic, so the application drives them through the SDK. In Python, each complaint triggers `client.beta.sessions.create(agent=AGENT_ID, environment_id=ENVIRONMENT_ID)` in the SDK's beta namespace, referencing resources that the CLI already manages.